Clear direction, in a legal summarization request to Claude, means stating the specific information the summary should include. It matters because no given document has a single correct summary. When a request lacks that direction, determining which details belong in the output can be difficult for Claude. Optimal results come from identifying the wanted information first, for instance the start date, end date, and monthly rent of a sublease.